A freelance consultant named Tobias advises several software shops. One client asked him whether he could script a shared default configuration for Claude Code across their organization, and Tobias wanted to check eligibility before quoting the work.

The relevant tool is the Claude Code Managed Settings API, which includes `POST /v1/organizations/claude_code/managed_settings/rbac_group_default` for setting, replacing or clearing the default Claude Code managed settings. Two conditions decide whether Tobias can use it. The API is available to Claude Enterprise organizations only, so his first question to the client is whether they are on Claude Enterprise. The API is also in beta, and a request from an organization that is not enabled for this beta returns `404`.

If the client qualifies, Tobias will also need an organization-level Admin API key with the `write:claude_code_managed_settings` scope, and each request must send `anthropic-beta: ce-claude-code-managed-settings-2026-10-06`.